Few people open the newsletter that a museum's membership officer sends, and she notices that the gray line beneath each subject just repeats it. Anthropic's Marketing plugin, in the knowledge-work-plugins repository, has an email-sequence skill with rules for both lines. For subject lines it calls for 2-3 options per email, with varied approaches: curiosity, benefit-driven, urgency, personalization and question-based. They should stay under 50 characters where possible, with a note on preview behavior on mobile. The gray line is the preview text, which the skill sets at 40-90 characters. It should complement the subject line and not repeat it, adding context or intrigue that increases the likelihood of an open. For a five-email renewal series, she would get 10 to 15 subject line options.